The plugin marketplace for Claude Cowork is something an organization's admins can govern in-product. Plugins bundle skills, connectors, and subagents, and admins curate which ones appear in the organization's marketplace. They can also configure distribution policies, pre-approve plugins, and apply group-level overrides that control availability per team. This governance works with SCIM groups.